Removing all computer or browser tools from a Claude Messages API request is done by dropping the toolset entry, since switching off every member is rejected. Finer adjustments to `computer_toolset_20260801` or `browser_toolset_20260801` work member by member and cover two settings, `enabled` and `defer_loading`; another field or an unrecognized member name also fails. Members that need only their defaults can be skipped, given `{}`, or given the default value again, with identical results. These per-member settings live in the entry's `configs` object.